"Compliance API not enabled" is the 400 error that a correctly scoped key receives in one situation involving Enterprise Frontier Safeguards. A Claude Console organization with those safeguards is linked to a Claude Enterprise parent whose Compliance API is off, and the call goes to an endpoint outside the small working set (Activity Feed, Transparency log, Safety Cases and Safety Notices, flagged messages). Endpoints for users, groups, roles, chats, files, and projects are examples. A Console Admin API key gets a 403 on those endpoints instead, since it can't carry their scopes.